Extracting form fields from a PDF in Claude Code can be requested in plain language, for instance: "Use the PDF skill to extract the form fields from `path/to/some-file.pdf`". Naming the skill in the request is all that is needed to use it. The condition is that the relevant plugin is already installed, which in this case is `document-skills` from Anthropic's anthropics/skills marketplace.